**Get Session Resource URL on Google Cloud (Anthropic managed)**

On Google Cloud (Anthropic managed), the beta Managed Agents endpoint Get Session Resource is reached at the host `claude.googleapis.com`. The Google Cloud project and the workspace ID are segments of the URL path, and the location segment is `global`:

```
https://claude.googleapis.com/v1/projects/$ANTHROPIC_GOOGLE_CLOUD_PROJECT/locations/global/workspaces/$ANTHROPIC_GOOGLE_CLOUD_WORKSPACE_ID/invoke/v1/sessions/$SESSION_ID/resources/$RESOURCE_ID
```

After `/invoke`, the path continues with the same `/v1/sessions/.../resources/...` route that the direct Claude API uses.